A front-end designer is tired of spelling out every small detail when asking an AI tool for a simple layout change, and he wonders whether a short request can ever be enough. Shopify Staff Engineer Paulo Arruda described such a case from early access to Claude Opus 4.6, when Shopify's engineers fed the model into iterative planning loops they had already built around Claude. In Anthropic's February 9, 2026 article, he said he asked Claude Opus 4.6 to move something from one page into another menu item and specified no details. By his account it moved the item, created many details he didn't know he wanted until he saw them, and "anticipated my next ask and just did it."